Approval has just come through for speeding up a plain-English-to-SQL helper on the Claude API, and the analyst who owns it asks what happens before any alternative gets tested.

This is the second stage of a measured latency search, the Claude API method for weighing many changes on an eval. The baseline runs first: the current setup alone, twice side by side over the same tasks, and the gap between the two is the noise. Five decision rules are then written down before the first comparison, so that no rule is chosen after seeing its result. They cover the wait and its percentile, what clears the quality bar, the cost limit per task, what counts as a difference in seconds, and how a tie is settled. The plan is also priced, with the final re-run of the chosen results held back.